Shipping a cheaper configuration of a Claude app comes down to one overall check with two outcomes. Clearing its pass criteria, called gates, means release. Missing them means giving an honest report of the best gated configuration the search found, and the data from that check is not reused to hunt for another winner. This deciding check, the overall stopping rule of an eval-driven cost-reduction search, is the joint confirm.